An IT administrator looks after Windows machines that run a tool matching process command lines. For the matching to work, he needs each Bash command from Claude Code to appear whole, in a single argument.

Claude Code 2.1.335 added a Windows managed setting for this, `disableWindowsBashCommandSplit`. On Pro and Max plans, setting it to `true` keeps Bash commands in one argument, for tools that match command lines.

```json
{
  "disableWindowsBashCommandSplit": true
}
```

He should weigh a trade-off before rolling it out: with the setting on, long commands may fail. The setting is noted as applying to v2.1.319 or later, so the machines need at least that version of Claude Code.